**The "Default folder is ignored" warning in Claude Code plugins**

`Default <folder>/ folder is ignored because the manifest sets "<key>"` is a warning shown by `claude plugin list` and the `/plugin` interface in Claude Code. It appears when a plugin has a default folder such as `commands/` and its `plugin.json` also sets the key that replaces that folder. Claude Code then loads the manifest paths and not the folder. A value that points inside the folder raises no warning:

```json
{ "commands": ["./commands/deploy.md"] }
```